**Timeline: three Claude for Government releases, 2026.08.24.1 to 2026.08.26.1**

**2026.08.24.1: control over Claude Desktop telemetry.** Two settings arrived under Config > Compliance and telemetry. An admin who wanted more or less of Claude Desktop's application event log in the telemetry collector could choose the amount with "Application event level (Claude Desktop)". An admin who wanted each record tagged could use "Telemetry resource attributes (Claude Desktop)", which adds the customer's own labels to every record. The first controls how much is sent and the second controls how it is labeled.

**2026.08.25.2: charts that a screen reader can read.** The charts on the Admin Console's Analytics page gained text alternatives. Screen readers could then announce a chart by its name and go through its plotted values in table form.

**2026.08.26.1: connectors per group.** The Group configuration pages gained connector management. Tenant admins and organization owners could add connectors for a single directory group or override the ones it inherited. Those changes were recorded under new activity types in the Compliance API feed, so a reader of that feed began to see types that had not appeared before.

**2026.08.26.1: clearer screen reader navigation.** The same release continued the Admin Console's accessibility work in three ways:

- Dialog options, repeated buttons and usage meters were announced with distinct names.
- Each page got a browser title of its own.
- Changing steps in a setup wizard moved keyboard focus to the new step's heading.